**Approving, blocking, or gating an action in Claude Code**

Three needs come up when Claude Code works in a project: letting a particular action go ahead without a prompt, blocking it outright, and making Claude Code check with you first. All three are handled by permission rules. Leaving an action out of your rules does not block it, because an unmatched action may still go ahead depending on settings such as the session's permission mode, the setting that governs tool call approval.